**`used_percentage` versus `/context` in Claude Code**

`used_percentage`, a field under `context_window` in the JSON that Claude Code passes to a status line script, gives the simplest accurate context state. The status line reports counts from the last API response. The `/context` command adds an estimate for messages added since that response, so it can show a higher figure than the status line until the next response arrives.